**Tenant ID**

**Tenant ID** is the OAuth field for a Claude Desktop managed MCP server whose registered client is a single-tenant Microsoft Entra app. It takes the organization's Directory (tenant) ID, and once it is set, **Scope** must be filled in too. GCC High and DoD tenants are the exception. For those, **Tenant ID** stays empty and the tenant's issuer goes into **Authorization server** instead:

```json
["https://login.microsoftonline.us/<tenant-id>/v2.0"]
```